**How a broad rule hurt billing accuracy in a Managed Agents triage agent**

On a usage-billed API product, customers with billing problems talk about API usage too, so a rule keyed to such words also catches their tickets. That happened in the Claude Cookbook tutorial on Managed Agents prompt versioning, published April 7, 2026, whose notebook defaults to `claude-sonnet-5-5`. Billing scored 4/5 on version 1 and only 2/5 afterwards, and the auth, dashboard and api-platform teams were unchanged at 5/5. The cause was the version 2 routing rule, which assigned every ticket mentioning API usage, rate limits, quotas or request volume to api-platform.